Finding an image or video, confirming its usage rights and licensing it can all happen inside one Claude conversation, according to a listing in the Claude marketplace on claude.com. The content covered is both creative and editorial, and the listing describes it as premium, non-AI generated and production-ready. The integration offering this is the Getty Images MCP server, whose tagline reads "Search, license, and use premium visuals with ease."